**I already billed a department using a cost-by-tag report. If someone now drags a chat out of its project, does the old usage jump to another cost code?**

As a rule, it stays put. In a Usage and Cost Analytics API report with chat and session tags, earlier usage keeps its value when someone later changes the tag or moves the chat or session into or out of a project. Usage that counted toward `CC-4410`, for instance, goes on counting toward it. There is one exception to allow for: after a move, some older usage doesn't follow this rule. These reports, which count tagged chats, Claude Code sessions, and Cowork sessions along with projects, are in beta for eligible Claude Enterprise organizations.